**How to manage service account members of a Claude API workspace**

The Claude API has five endpoints for service account workspace members: list, create, get, update and delete. All five share one authentication rule, so the credential comes first.

**Step 1: Obtain an OAuth access token with the `org:admin` scope.** Admin API keys are not accepted on these endpoints. The token comes from one of two places. One is the `ant` login command:

```
ant auth login --scope org:admin
```

The other is a workload identity federation (WIF) rule.

**Step 2: See which service accounts are members.** Call List Service Account Workspace Members with the ID of the workspace.

```
GET /v1/organizations/workspaces/{workspace_id}/service_accounts
```

**Step 3: Add a service account member.** Create Service Account Workspace Member uses the same path with a different method.

```
POST /v1/organizations/workspaces/{workspace_id}/service_accounts
```

**Step 4: Work with one member.** Append its `service_account_id` to the path. A `GET` there retrieves the member, a `POST` updates it, and a `DELETE` deletes it.

```
GET    /v1/organizations/workspaces/{workspace_id}/service_accounts/{service_account_id}
POST   /v1/organizations/workspaces/{workspace_id}/service_accounts/{service_account_id}
DELETE /v1/organizations/workspaces/{workspace_id}/service_accounts/{service_account_id}
```

The read operations in steps 2 and 4 carry the same requirement as the write operations: listing or retrieving a service account member also needs the `org:admin` OAuth token rather than an Admin API key.